Updating a chart or a figure in a dashboard that Claude built goes through Claude. The user either describes the change in the chat or adds a comment and keeps the Send to Claude box checked. Dashboards come from Claude Data, which paid plans include. A quiz, a planner or other work outside the standard kinds is changed in those same two ways; Claude calls such work a custom artifact.